# Design note: why a Claude eval runner records usage and leaves cost alone

In evals built with the `/claude-api build-eval` workflow, the runner stores raw facts in each `results.jsonl` row, and `cost_usd` is worked out afterwards. The inputs are the row's `model` and `usage`, together with `judge_model` and `judge_usage` when a second model grades the output. The full report viewer performs the derivation when it is on disk; otherwise it is done at reporting time.

This split means that switching models cannot leave an old rate attached to new results. The judge fields matter as much: in a model-graded eval that omits them, as much as half of the real cost is hidden.

Exact names are required, because the full viewer looks up its performance keys literally. The `usage` object holds `input_tokens`, `output_tokens`, `cache_read_input_tokens` and `cache_creation_input_tokens`, alongside the row keys `latency_s`, `tool_calls` and `web_searches`. A flow that measures other fields lists them under `perf_fields` in `.claude/hillclimb/<flow>/_state.json`.

Prompt cache writes are charged at 1.25× the input rate, so 8,000 cache-write tokens cost the same as 10,000 ordinary input tokens. If the viewer's built-in price table lacks a model, a `prices: {model_id: {in, out}}` map in `_state.json` supplies the rates.

Derived cost depends on a truthful `model` value, which is why the value is copied from the response and never from configuration. The runner also asserts it: any difference from the requested model, other than a documented alias resolving to its snapshot, fails the attempt loudly. A capacity reroute or provider fallback would otherwise spoil the comparison unnoticed. Some fallbacks do not surface in response fields, so totals are checked against provider usage or billing records when available.